Changing what a credential may do in Claude's Compliance API means replacing it rather than editing it. Say a tool must start reading organization metadata with `read:compliance_org_data`: you issue a second Compliance Access Key with the full set of scopes you want, and afterward delete the first, since scopes on this key type are immutable after creation. The other key type is fixed too. Whatever Compliance API scopes a Console Admin API key got when it was made are the most it will ever have.